**Collect first, compute later**

Price-to-earnings (P/E) ratios and stock returns for a company and its peers are worked out from files stored in `/tmp/earnings-preview/`, not while the data is being fetched. The arithmetic waits for Phase 6, called Verification, and the Competitor Analysis stage (Phase 3) only gathers and saves raw values. Claude is given this ordering by `earnings-preview-single`, the single-company earnings preview skill of the S&P Global plugin in the anthropics/financial-services repository.